**Q: I added a second tool to the chatbot from Anthropic's customer support agent guide, and now I get "An unexpected tool was used". Is that a Claude API error?**

That message comes from the Python example itself. Its `handle_tool_use(func_name, func_params)` method dispatches on the tool name and recognizes only `get_quote`, raising an exception for any other name:

```python
def handle_tool_use(self, func_name, func_params):
    if func_name == "get_quote":
        premium = get_quote(**func_params)
        return f"Quote generated: ${premium:.2f} per month"

    raise Exception("An unexpected tool was used")
```

`func_name` is the `name` from Claude's `tool_use` block, and `func_params` is its `input`, unpacked as keyword arguments. For a premium of 100, the method returns the string `Quote generated: $100.00 per month`. Your new tool needs its own branch here, in addition to its definition in `TOOLS`.